Figures on a PDF page can be roughly located by rendering the page at high resolution and marking every pixel that is not pure white, meaning not `[255, 255, 255]`. This only yields a mask: the steps of finding contours, computing bounding boxes and saving the detected figures remain unwritten, and real use would need more sophisticated detection, as the pdf skill's REFERENCE.md in Anthropic's anthropics/skills repository notes. It presents the idea as its second figure-extraction method, built on pypdfium2 and NumPy.

```python
import pypdfium2 as pdfium
import numpy as np

pdf = pdfium.PdfDocument("document.pdf")
for page_num, page in enumerate(pdf):
    bitmap = page.render(scale=3.0)
    img = bitmap.to_pil()
    img_array = np.array(img)
    mask = np.any(img_array != [255, 255, 255], axis=2)
```